**Q: Naming convention for MCP tools? And which fields does each one need?**

Anthropic's mcp-builder skill, in its Node/TypeScript guide for v2 of the MCP TypeScript SDK, uses snake_case, action-oriented names with a service prefix: `slack_send_message`, `github_create_issue`, `asana_list_tasks`. It gives every tool a `title` (the display name), a `description`, an `inputSchema` if the tool takes arguments, and `annotations`, which are hints for clients. The guide's minimal tool has all four:

```typescript
server.registerTool(
  "example_greet",
  {
    title: "Greet",
    description: "Greet someone by name",
    inputSchema: z.object({ name: z.string().describe("Who to greet") }),
    annotations: { readOnlyHint: true }
  },
  async ({ name }) => ({ content: [{ type: "text", text: `Hello, ${name}!` }] })
);
```